Kenji is drafting the list of approved models for his engineering department, which runs Claude Code through Amazon Bedrock with models that resolve to `us.` profiles. He wants Opus 4.8 and Sonnet 4.5 allowed and is unsure how to spell them.

With `enforceAvailableModels` set in managed settings, Claude Code's startup model checks, which test whether the account can use a model, compare each `availableModels` entry with the inference profile ID they would send. That comparison includes the region prefix, such as `us.`, so Kenji should write the list in those IDs:

```json
{
  "availableModels": ["us.anthropic.claude-opus-4-8", "us.anthropic.claude-sonnet-4-5-20250929-v1:0"],
  "enforceAvailableModels": true
}
```

This permits Opus 4.8 and Sonnet 4.5 for his deployment. The enforcement applies on the Amazon Bedrock Invoke API and needs Claude Code v2.1.287 or later.